Reviewing a contract and summarizing it for the business are separate jobs in the commercial-legal plugin of Anthropic's claude-for-legal repository. The full memo comes from the vendor-agreement-review or saas-msa-review skill. Claude is then told to take that memo as its input and compress it, rather than going back and reviewing the contract a second time. The skill that performs this compression for readers outside legal is `stakeholder-summary`.